Personal details that have nothing to do with work may be missing after memories are imported into Claude from another AI provider. Claude's memory concentrates by design on work-related topics so that Claude is a more effective collaborator. Users on the new memory experience can add a particular detail by asking Claude in chat. The other route is to select "Open" beside Claude's memory in Settings > Your Claude (Settings > Memory in the older layout) and type into the "Tell Claude what to change" box.